A user's favorite color changes from blue to green, and the stored preference has to follow. The first request below makes that swap. The second supplies no replacement, so it simply removes the text. After either edit, your application should reply with `The memory file has been edited.` and append a line-numbered snippet of the changed file. Both requests use `str_replace` from the Claude API memory tool.

```json
{"command": "str_replace", "path": "/memories/preferences.txt", "old_str": "Favorite color: blue", "new_str": "Favorite color: green"}
```

```json
{"command": "str_replace", "path": "/memories/preferences.txt", "old_str": "Favorite color: blue"}
```